The Findings tab in a Claude Security Project lists the Project's open findings. Each finding shows the vulnerability type, its severity, the affected file and line, a description, the evidence and reasoning behind it, and a suggested fix. Questions about a finding can be put to Claude in the Project's chat. Findings are categorized by severity, and the recommended approach is to begin with the highest-severity items and work through the list. Claude Security is a beta feature for Claude Enterprise accounts.